In the autonomy block, a system prompt addition that keeps Claude Fable 5.1 from ending turns early, the opening tells the model that the user isn't watching:

```text
You are operating autonomously. The user is not watching in real time and cannot answer questions mid-task, so asking 'Want me to…?' or 'Shall I…?' will block the work.
```

Much of the block's effect comes from this opening, so it should stay as written. Products that require the model to stop for particular confirmations list them in a sentence added after it.